**Q: I've been telling my agent to end every `AskUserQuestion` option list with "Other" so people aren't boxed in. That's required for custom answers, right?**

No, you can remove that instruction. `AskUserQuestion`, the tool that lets an agent ask a user for a decision through concrete options, automatically appends a free-text option to each question. People can already type their own answer when none of the listed choices fits.

The Claude API skill's `latency-optimize` workflow handles it this way: the agent supplies two to four concrete options per question, puts its recommendation first, and adds no "Other" entry of its own. If it asks which latency result to apply, for example, it lists only the real candidates, and the tool provides the free-text choice.